**A startup log line for a deployed agent**

Ingrid operates a TypeScript agent on a server where she cannot watch conversations live. After each deployment she wonders whether the custom extras came along, and her habit is to log in and check that the folder exists. An existing folder does not tell her what the session loaded.

The Claude Agent SDK reports this itself. Plugins, the local packages that extend Claude Code, appear in the system initialization message when they load successfully. In TypeScript, Ingrid checks for `type` `"system"` and `subtype` `"init"`, then logs three fields:

```typescript
import { query } from "@anthropic-ai/claude-agent-sdk";

for await (const message of query({
  prompt: "Hello",
  options: { plugins: [{ type: "local", path: "./my-plugin" }] }
})) {
  if (message.type === "system" && message.subtype === "init") {
    console.log("Plugins:", message.plugins);
    console.log("Skills:", message.skills);
    console.log("Commands:", message.slash_commands);
  }
}
```

The first field holds a value such as `[{ name: "my-plugin", path: "/absolute/path/to/my-plugin" }]`.